`~~marketing automation` is the placeholder that Anthropic's marketing plugin uses for its Marketing automation category; it refers to whichever such platform the user connects. The plugin, found in the repository anthropics/knowledge-work-plugins, includes a HubSpot MCP server for this category. Three other options are listed: Marketo, Pardot and Mailchimp. Any MCP server in the category works in place of the included one.